Wireless debugging with ADB (Android Debug Bridge) takes two steps, according to the Flutter troubleshooting guide in the Zoom plugin for Claude's Video SDK skill. The developer completes `adb pair` first and then `adb connect`. If the connection drops, the guide says to rerun the connect command and verify the result:

```bash
adb connect <ip:connect-port>
adb devices -l
```